**A plugin "not found in marketplace" in Claude Code**

Someone installing from a Claude Code marketplace can see `Plugin "<manifest-name>" not found in marketplace "<marketplace>"` even though the plugin is listed. This happens when they type the name declared in the plugin's `plugin.json` while the plugin's entry in `marketplace.json` carries a different one. The marketplace owner avoids the error by giving both fields one value, so that the manifest name and the entry name are identical.